**Q: Planning a model upgrade and I'd like to leave our system prompts untouched to reduce risk. Any downside?**

You may pay more for the same results. In August 2026, Anthropic evaluated 44 support tickets under six system prompts, each adding one pattern common in prompts for older models to the same clean prompt. On Claude Opus 5, prompts written for Claude Opus 4.8 cost 36% more per ticket than they had on Claude Opus 4.8, with no change in accuracy.

A prompt audit, which reviews the prompt against the model you now run and removes outdated patterns, cut Claude Opus 5's cost per ticket by 14%. In rounded figures that is 3.43 to 2.93 US cents; the 14% comes from unrounded means.